**Session (Claude Code)**

A session in Claude Code is a saved conversation tied to a project directory. Claude Code stores the session locally while you work, which supports three uses. You can resume where you left off, you can branch the conversation to try a different approach, and you can switch between tasks that each have their own conversation. In the CLI, `claude --continue` reopens the most recent session in the current directory.